A travel startup wants Claude to visit hotel sites, fill in date fields, and read back room availability. Its developer has begun provisioning an entire virtual desktop just to display a web browser that Claude can see and click.

Since every step happens inside webpages, the browser use tool on Claude Platform is the closer fit. Its member tools, the individual actions Claude can call, read and act on the page itself, and it doesn't need a full desktop environment. That removes the virtual desktop from the plan. The computer use tool (`computer_toolset_20260801`) works at another level, with screenshots plus mouse and keyboard control of a desktop. It becomes the relevant choice if the startup's workflow later leaves the web, for example to enter bookings in an installed desktop program.